**Annotated reading: Anthropic's example ticket routing prompt in Python**

Below is a shortened form of the prompt that Anthropic's example sends to Claude to classify a support ticket. The function `classify_support_request(ticket_contents)` assembles it as an f-string named `classification_prompt`.

```python
def classify_support_request(ticket_contents):
    classification_prompt = f"""You will be acting as a customer support ticket classification system. ...

        <request>{ticket_contents}</request>

        First, write a one-sentence summary of the request inside <summary> tags.

        Then, output the appropriate classification label for the request inside an <intent> tag. The valid intents are:
        <intents>
        <intent>Support, Feedback, Complaint</intent>
        <intent>Order Tracking</intent>
        <intent>Refund/Exchange</intent>
        </intents>

        A request may have ONLY ONE applicable intent. Only include the intent that is most applicable to the request.

        ... examples ...

        ... Return only the summary and the intent.
        """
```

Five key components are visible, in reading order:

1. **Role.** The opening sentence casts Claude as a classification system.
2. **Ticket text.** The f-string drops the ticket between `<request>` tags. The TypeScript, C#, Go and Java versions name this variable `ticketContents`, and the PHP version names it `$ticketContents`.
3. **Output format.** The summary comes first, in `<summary>` tags, and the label comes second, in `<intent>` tags. The closing lines state that order again and finish with "Return only the summary and the intent."
4. **Valid intents.** An intent is the label that names what the customer wants. The list has three entries, and `Support, Feedback, Complaint` counts as one entry despite its commas. Claude is told to return a single intent, the most applicable one.
5. **Few-shot examples.** These sample requests with their expected outputs occupy the part elided above as `... examples ...`.